Claude Opus 4.8, Claude Opus 4.7 and Claude Opus 4.6 are the 4-series Opus models that appear among the current recommended Claude models, all with the status Active. The Claude API identifies them by the aliases `claude-opus-4-8`, `claude-opus-4-7` and `claude-opus-4-6`. Each has a context window of 1M tokens and a max output of 128K tokens. With the Python SDK, the Models API returns a model's name and limits from its alias:

```python
m = client.models.retrieve("claude-opus-4-7")
m.display_name
m.max_input_tokens   # context window (int)
m.max_tokens         # max output tokens (int)
```